**Server-managed settings and Cowork task deletion**

Server-managed settings are one of the managed sources that Claude Desktop reads when it checks for Cowork (local mode) tasks to delete under the HIPAA configuration, an organization setting on Claude Enterprise plans. Claude Desktop uses one managed source at a time. An organization that sets `cleanupPeriodDays`, the number of days a computer may keep inactive Cowork tasks, in Claude Code's managed settings and also uses server-managed settings should have an Owner set `cleanupPeriodDays` in server-managed settings too.